A reconciliation job at a property management firm compares two lists each week: everyone in its Claude Enterprise (claude.ai) organization and everyone who accepted an invitation. It raises an alarm for a handful of employees who appear only on the first list.

The job assumes a single way in, and Claude Enterprise has two. A person becomes a member by accepting an invite, or through the organization's single sign-on where that is configured. This firm has single sign-on set up, so an invitation is not the only explanation for a membership.

To know who belongs, the developer should read the Admin API's member list, `GET /v1/organizations/users`. The invite list, `GET /v1/organizations/invites`, tracks invitations and their status of `pending`, `accepted` or `expired`. Both reads work with an Enterprise Admin API key that has the `read:members` scope.